A developer at a payroll startup has pasted Anthropic's "Payments, account numbers, and financial records" block into a Claude agent's system prompt. Seeing its firm wording against sending money, he plans to remove the manual review step on the transfer tool and ship the same afternoon.

Both parts of that plan skip something Anthropic advises. The block is guidance for Claude and has no power to enforce anything. Any tool capable of moving money should still have a person approving every call, so the review step on transfers needs to stay.

The block can also alter how Claude handles routine work, which is why Anthropic says to test it on your own tasks. Before release, he should run the agent's everyday payroll jobs with the block in place and look at how the results differ from what he had before.